A graduate student studying price swings in digital assets wants to know exactly which market lookups Claude could perform for him before he plans a project around them. He needs prices, order books, candle series and past trades.

The Gemini MCP plugin, which brings the Gemini digital-asset exchange into Claude, names its tools in its listing in the Claude plugin marketplace on claude.com. Its market-data tools include:

```
gemini_list_prices
gemini_list_symbols
gemini_get_symbol_details
gemini_get_ticker
gemini_get_ticker_v1
gemini_get_order_book
gemini_list_candles
gemini_list_derivative_candles
gemini_list_market_trades
```

Candles summarize price movement over intervals of time, and an order book lists waiting buy and sell orders. Two ticker tools appear, `gemini_get_ticker` and `gemini_get_ticker_v1`, and so do two candle tools, one of them named for derivatives. The listing says the plugin gives real-time access to Gemini's public market data across spot and derivatives, which the student can query in natural language.